Zain Mirza, a Claude Ambassador from LSE in Anthropic's campus program, said the role "has been one of the most rewarding parts of my university experience." Mirza described planning packed-out AI events and giving direct feedback to the team to shape the future of education. Mirza also reported building friendships and growing a personal network threefold through the role.